**MCP tunnels for servers on a private network**

An MCP tunnel is the option to look at when a Model Context Protocol (MCP) server runs on your private network and isn't open to the internet. Claude's custom connectors connect from Anthropic's infrastructure and need the server reachable from the public internet on port 443, which a private server doesn't provide. If your organization is on an Enterprise plan, see whether an MCP tunnel fits.